`foundry.ClientConfig` carries the settings for Microsoft Foundry in the Anthropic Go SDK. Fill in `Resource` together with `APIKey`, or use `AzureADTokenProvider` in place of the key for Microsoft Entra ID. The environment variables `ANTHROPIC_FOUNDRY_API_KEY` and `ANTHROPIC_FOUNDRY_RESOURCE` are the alternative to setting fields. The config is the only argument to `foundry.NewClient(cfg)`, which constructs the client.

```go
import "github.com/anthropics/anthropic-sdk-go/v2/foundry"
```